Aleksander is adding an automated reviewer that must approve each pull request before it merges. He has seen a nightly review agent that remembers its previous pass, and he wonders whether his gate should remember earlier pull requests as well.

It should not. A review job on the Claude Agent SDK can resume the previous run's session, start fresh each time, or start fresh with the prior findings fed in. A fresh session per invocation is the choice when each unit of work gets judged on its own, and a CI reviewer that gates pull requests is that kind of job. No old opinions and no carried context should steer the current verdict.

In Python, an agent resumes through `ClaudeAgentOptions(resume=...)`, as the Claude Cookbook's scheduled repository reviewer does. Aleksander leaves `resume` out, so each pull request's review starts empty.